Sessions that break silently in a Zoom App can come from how its cookies are configured. A Zoom App runs in the embedded browser of the Zoom client, and that browser has its own requirement for cookies. The Zoom plugin's zoom-apps-sdk skill states the requirement under its cookie configuration gotcha: each cookie needs `SameSite=None` together with `Secure=true`.